`betas` is an optional List of String on the `anthropic_beta_vault` resource in the Anthropic Terraform provider (public beta), the resource that manages a vault of credentials for agents. Its entries are values to send in the `anthropic-beta` header. They are added to two other sources of header values: `managed-agents-2026-04-01`, which is always sent, and whatever the provider's own `betas` contains.